Rui Shrestha, an IT administrator, wants a quick terminal check of one project label category from claude.ai before writing any real code. He has the category's `tkey_` ID and no SDK installed.

A single curl call to the Claude API's Get Project Tag Key endpoint handles it:

```bash
curl https://api.anthropic.com/v1/organizations/apps/project_tag_keys/$PROJECT_TAG_KEY_ID \
    -H 'anthropic-version: 2026-10-21' \
    -H 'anthropic-beta: ce-project-tags-2026-10-09' \
    -H "Authorization: Bearer $ANTHROPIC_API_KEY"
```

He sets `PROJECT_TAG_KEY_ID` to the tag key's ID. The value in `ANTHROPIC_API_KEY`, sent as the Bearer token, has to be an organization-level Admin API key with the `read:project_tags` scope. Because curl adds no beta header by itself, the `anthropic-beta` line must stay; without it the response is `404`. The project tags Admin API is in beta for eligible Claude Enterprise organizations.